**Q: We deleted an old self-hosted environment, and now Claude Tag won't start new sessions in some Slack channels, even though a channel rule points them to a working environment. Why doesn't the rule take over?**

A channel rule, which picks an environment for channels whose names match a pattern, doesn't replace a workspace or **Slack** page setting whose self-hosted environment has been deleted. Claude Tag skips the rule in that case, and new sessions in matching channels can't start until the setting changes.

To fix it, an Owner opens **Claude's access > Channels**, goes to the affected workspace's page or the **Slack** page, and picks a different environment in **Environment** under **Sessions** on the **Advanced** tab. Test in a fresh thread.